An engineer onboarding a customer to Enterprise Frontier Safeguards (EFS) from a laptop and a deployed job doing the same work authenticate differently on Claude Platform. Both make user profile and eligibility list calls, known as onboarding calls. The engineer, working on their own machine, uses CLI sign-in. The deployed job is a workload, so it presents a Workload Identity Federation token that has the `workspace:developer` scope.